Which extra fields you can read about your own Amazon S3 bucket in the Enterprise Frontier Safeguards beta depends on its lifecycle stage in the Admin API. At the `draining` stage, you can tell that a delete has begun when `removal_started` is `true`. At the `available`, `active`, and `draining` stages alike, the `status` object reports the outcome of the latest check as `healthy` and the time of that check as `last_checked_at`. Those two values can be stale if Anthropic's daily check reached no result.